Claude Opus, Claude Sonnet and Claude Haiku share Claude's core capabilities. All three model families can generate text, handle coding, analyze images and carry out other tasks. What separates them is the balance each one strikes among intelligence, speed and cost, so a developer picks between them on those grounds and not on whether a core capability such as image analysis is present.